Manipulating an image, parsing or transforming a document, running mathematical computations and models, and generating a custom-formatted report are all tasks a developer can hand to Claude through the Anthropic API. They use the same setup that serves data analysis: one feature moves files in and out, and another lets Claude run Python. Those two features are the Files API and the code execution tool.